**How to declare freshness in a community legal skill for legal-builder-hub**

legal-builder-hub is the plugin in Anthropic's claude-for-legal GitHub repository that discovers and installs community legal skills. If your skill bundles reference content under `references/`, such as regulations, statutes, procedures, forms or checklists keyed to current law, the hub asks you to declare how fresh that content is. You do this with four fields in the frontmatter of `SKILL.md`.

```yaml
---
name: my-legal-skill
description: ...
last_verified: 2026-04-15
freshness_window: 6 months
freshness_category: regulatory
verified_against:
  - https://www.ecfr.gov/current/title-16/part-312
---
```

1. Set `last_verified` to the date you last confirmed that the bundled references are current. Write it as an ISO 8601 date, `YYYY-MM-DD`. A date in the future is treated as `unknown`.
2. Set `freshness_window` to how long that verification is good for. The default is 6 months for regulatory or statutory content and 12 months for procedural or stylistic content. The value must read `N days`, `N months` or `N years`, with N a positive integer no greater than 120.
3. Choose one `freshness_category`. Use `regulatory` for rules, statutes and agency guidance, which move fast. Use `procedural` for court rules, filing procedures and forms tied to procedure. Use `stylistic` for house style, formatting templates and clause libraries. Use `stable` for historical references, bar exam outlines and doctrinal primers that move on the scale of years rather than months. When you are unsure, pick the narrower, faster-moving category.
4. Under `verified_against`, list the URLs where you did the checking, so that a user can open them and check the sources personally.